**Timeline: Anthropic's small business program in 2026**

This sequence follows the account that Lina Ochman, Anthropic's Head of U.S. SMB, published on September 10, 2026.

**Before launch.** Anthropic surveyed small business owners. Openness to new AI tools stood at 81%, and the leading pain point was staff not knowing how or when to use such tools.

**May.** Anthropic launched Claude for Small Business, a Claude Cowork plugin that links Claude to tools owners already use for back-office work.

**The following six weeks.** The Claude SMB Tour brought free, half-day workshops to ten locations, including Chicago, Tulsa and Birmingham. Attendance came through local partners in every case, as chambers of commerce, regional AI hubs and economic development organizations invited their members.

**After the tour.** Ochman wrote that owners were excited and empowered by AI but lacked the resources and community needed to adopt it at scale. Anthropic responded by launching the Claude SMB Trainer Program, an initiative to bring Claude workshops to small and medium-sized business communities across the United States.

**September 10.** The article said the Trainer Program was kicking off with two sessions, one in San Francisco and one in New York City. Their purpose was to give community and AI partner organizations the tools to help others with AI fluency best practices, inspired by Anthropic's SMB-focused course, and with hands-on learning. The same article announced part two of the Claude SMB Tour for that fall.

**September 16 (planned).** Part two was to open in Boston, the first of an all-new slate of cities. Anthropic said it would gather more feedback from small businesses and entrepreneurs to improve the product.